Some users cannot use a workload identity federation profile and cannot log in with the `ant` CLI either. A third way remains for them to authenticate Terraform against their Anthropic organization: an Admin API key. The key is placed in the `ANTHROPIC_API_KEY` environment variable, which the Anthropic Terraform provider uses when a configuration is applied.